**My understanding is that Glean Assistant pulls from several of a company's systems to answer a question, and that it uses Claude models. Do I have that correct?**

Yes, on both points. Glean's listing in the Claude Marketplace says that Glean Assistant brings together information from connected systems to help employees answer questions and make informed decisions. It also says that the Assistant does this with Claude models, working from company knowledge. Glean Assistant is one of two products featured in the listing for Glean, which calls itself a context platform for enterprise AI. The other, Glean Agents, is aimed at completing multi-step tasks and taking action across connected apps, whereas the Assistant's described role is finding answers and supporting decisions.